**The Engineer as Reviewer: Hércules Gimenes on Claude Code at Brex**

Anthropic's article "How Brex improves code quality and productivity with Claude Code," dated October 30, 2025, drew on conversations with three employees of Brex, the intelligent finance platform. They were Hércules Gimenes, Software Engineering Lead on the Product AI team; Sumeet Marwaha, Head of Data & Analytics; and Andy Reed, Senior Content Designer. Brex teams reported 3-4x productivity improvements on specific tasks with Claude Code, Anthropic's agentic coding solution, but Gimenes put the emphasis on how the engineer's role changed.

"Claude Code offers a mindset shift," he said. "Instead of being in the driver's seat, you're the reviewer of the changes that Claude introduces. You're guiding the vision and direction." In the article's account, Brex engineers came to spend their attention on architecture and problem-solving rather than on implementation details.

Gimenes did not describe the gain as hours recovered. "I don't think I save time using Claude Code," he said. "I refine the problem itself much more." The time he once spent on a single attempt could cover three approaches to the same problem, and after the third he had a much clearer understanding and a much cleaner interface.

One episode did involve raw speed. At a Brex company hackathon, Gimenes used Claude Code's headless mode to build a sophisticated submission agent in just a few hours, something that would typically take days of development.

His summary label for Claude Code was an "everything tool," useful for integrating Brex's domain knowledge with external best practices.